**Q: Our back end already authenticates as our Linked billing app's operator service account. Can I reuse it to read usage, maybe by adding the admin scope?**

Don't do either. In Claude Platform OAuth Linked billing (beta), the operator service account gets its access through a federation rule, and by default that rule grants `workspace:developer`. It doesn't grant `org:admin`, so the account is the wrong caller for the Usage and Cost Analytics API.

Putting `org:admin` on it isn't a narrow fix, because that scope opens up the entire Admin API and not only usage reports. Keep the operator service account for work such as status checks and the unlink endpoint. Read usage with a different Admin API credential, for example an Admin API key or an OAuth access token with `org:admin`.